Runtime hardening, together with sandbox image quality, sits on your side of the line when you self-host a sandbox for Claude Managed Agents (beta). Anthropic neither inspects nor verifies the image you build, and a supply-chain compromise in it cannot be detected from Anthropic's side. Three recommended practices are to drop Linux capabilities that are unnecessary, to run as a non-root user, and to make the root filesystem read-only.